Tracing a suspect lot into shipped goods is harder on Infor M3, because its delivery lines have no lot on them. What they can yield is a set of candidate shipments by part and date, every one of which stays unverified until confirmed. This caveat appears among the inputs of the `ncr-writeup` skill, which writes nonconformance reports in Claude for Manufacturing, Anthropic's plugin for plant work.